You suspect a workload is sending Anthropic a JWT it has already traded for a Claude API access token, and you want confirmation. Workload Identity Federation allows one exchange per `jti`-bearing identity token by default, and it labels each refused repeat with the reason `jti_reused`. To see that label, open the Claude Console and go to `platform.claude.com/keys/workload-identity?tab=history`, the authentication history page.